**How to turn on Claude Projects for a Team or Enterprise organization**

Projects are a public beta feature in which Claude takes a stream of related tasks in one conversation and starts a thread for each. On Team and Enterprise plans, an Owner of the organization enables them. Review the organization and seat requirements before you begin, because some organizations can't use Projects.

Turn on these three settings, keeping to this order:

1. **Cloud sessions**, under **Organization settings > Claude Code** (claude.ai/admin-settings/claude-code).
2. **Chat and Cowork unified**, under **Organization settings > Capabilities** (claude.ai/admin-settings/capabilities).
3. **Project coordinator**, under **Organization settings > Projects** (claude.ai/admin-settings/projects).

The last setting takes its name from the role Claude plays in a project, the project coordinator. A Team plan Owner may find that toggle already enabled, since it can be on by default on that plan. It can also be turned off.

To verify the result, visit claude.ai/code/projects/browse. A **New project** button on that page confirms that Projects are on.

Members will meet a similar word inside each project. The General section of **Project settings** has a **Coordinator** setting, which picks the model for Claude in the project conversation and is separate from the organization toggle. Next to it are **Threads**, which sets the model and effort level for new threads, **Project instructions**, the standing rules that every new thread receives, and **Name and icon**, which control how the project appears in the sidebar.